**Wolfram in the Claude Marketplace: Questions and Answers**

**Q: Is there a Wolfram thing for Claude?**

Yes. Wolfram has a listing in the Claude Marketplace, at claude.com/marketplace/plugins/wolfram, under the tagline "Inject precise, real-time computation and knowledge". What the listing offers is the Wolfram MCP Server, and the page carries an "Add to Claude" link for adding it. The listing describes the server as something that "transforms your AI environment into a rigorous computational powerhouse", which is the listing's own wording for what the product is meant to do.

**Q: I've heard the Wolfram MCP Server is just a wrapper around Wolfram|Alpha. Is that right?**

That covers only half of it. The Wolfram MCP Server integrates two things: Wolfram Language and Wolfram|Alpha. Its listing in the Claude Marketplace says that by integrating both, the server gives an AI environment access to "curated data and sophisticated algorithms". The tool list reflects the pairing as well, since it includes one tool named WolframLanguageEvaluator and another named WolframAlpha. A description that mentions only Wolfram|Alpha leaves out Wolfram Language, which is the language that user queries are converted into for evaluation.

**Q: I'm new to all this, so bear with me. If I add Wolfram and ask a math question, does my question get turned into Wolfram's own language, worked out there, and then put back into the answer I read?**

Yes, that matches the process that the Wolfram listing in the Claude Marketplace describes. It starts when a user submits a query. The LLM (large language model) then works with Wolfram to convert that query into Wolfram Language for precise evaluation. Finally, the exact results of the evaluation are incorporated into the response that the LLM provides. According to the listing, then, the reply still comes from the LLM, while the exact results inside it come from the Wolfram Language evaluation.

**Q: I work across several technical fields. What kinds of problems is the Wolfram MCP Server pitched for, and what does it promise about result quality?**

The Wolfram listing in the Claude Marketplace gives three example uses: solving complex differential equations, analyzing chemical structures and querying real-time socioeconomic data. On quality, the listing claims that the Wolfram MCP Server ensures the AI has the "computational brain" necessary "to deliver verified, high-level technical results that can be trusted". That statement about verification and trust is the listing's claim for the product. The three examples cover mathematics, chemistry and current data about societies and economies.

**Q: Three tools in the Wolfram server, correct? Names?**

Correct, there are three. The Wolfram MCP Server, as listed in the Claude Marketplace, provides these tools:

- WolframContext
- WolframLanguageEvaluator
- WolframAlpha

Each name is written as a single word with no spaces. The tool name WolframAlpha has no vertical bar, unlike the name of the service, which is written Wolfram|Alpha. Two of the names echo the technologies that the server integrates, Wolfram Language and Wolfram|Alpha, and WolframContext appears first in the listing's order.